Because, in the skill's words, "sending a C&D starts a fight," a cease-and-desist draft is routed to the approver the user named and held until sign-off before going anywhere. To make sure those names are right, the user is asked at the close of the enforcement posture questions to confirm one for every letter type. The cold-start-interview skill of the ip-legal plugin in anthropics/claude-for-legal ranks this approval setting as the plugin's single most important one.